During routine key rotation, an engineer at a car rental group generates a fresh admin credential in the Claude Console and drops it into a reporting job. The job now reaches only one of the group's organizations. Other jobs that still use older credentials behave as they did.

Both observations match the December 8, 2026 release in which Centralized Management left beta. Admin API keys newly created in claude.ai or the Claude Console covered just one organization, and Admin API keys that already existed kept their access.

If the job has to span the group, the engineer creates the Admin API key at admin.claude.com, where keys work across all of a parent organization's organizations. That option is available once the parent organization is enrolled in Centralized Management and includes a Claude Enterprise organization.